Moving an administration script from a Claude Console organization to a cloud platform means changing where requests go and how they authenticate. The standard credentials, such as a Console Admin API key (`sk-ant-admin...`), give way to the platform's credentials, and the destination becomes the platform's base URL. This is how the Admin API is called on Claude Platform on AWS and on Claude Models on Google Cloud (Anthropic managed), with the latter using its organization-level base URL.